One approval from a customer is enough, and after it the developer decides request by request who pays for Claude API usage. Getting there begins with a user profile that the developer creates to represent the customer. A holder of the Billing or Admin role in the customer's Claude organization then uses the "Link your Claude organization" button and approves the app on Claude's approval page. From that point the back end sends the customer's requests as the app's operator service account, a non-human account in the developer's organization. These steps set up Linked billing, which is in beta.